**Keeping an S3 folder read-only in a Bedrock agent session**

An S3 folder stays read-only in Claude Managed Agents on Amazon Bedrock (beta) when the sandbox's execution role has no write access to it. That is the role of the sandbox named in `environment_id`, which differs from the session's `execution_identity` role. Sandbox code can use it to call S3 directly, and may also be able to remount the folder in the opposite mode. For this reason, setting `mount_as` to `read_only` on the `s3_mount` resource fixes only how the folder is mounted at each sandbox start.